Type hints and a docstring replace a handwritten JSON schema when a Python function becomes a Claude tool. A signature such as `def get_weather(location: str, unit: str = "fahrenheit") -> str:` states the arguments, while the docstring gives a summary line and describes each parameter under `Args:`. The Anthropic Python SDK builds the schema from these once `@beta_tool` is applied, and the function is then ready for the beta tool runner.

```python
from anthropic import Anthropic, beta_tool

@beta_tool
def calculate_sum(a: int, b: int) -> str:
    """Add two numbers together.

    Args:
        a: First number
        b: Second number
    """
    return str(a + b)
```